**Q: For our runbook: which messages can a Compliance API 401 show when the key is the problem, and what does each mean?**

The error type is `authentication_error`, with one of three messages:

- `API key is invalid.` The value sent matches no usable key. Compare it with your stored secret, and create a new key if the stored copy is wrong.
- `API key has been deactivated.` The key was disabled or deleted. Re-enable a disabled key; replace a deleted one.
- `API key has expired.` A Console Admin API key passed its expiration date. Create a new key.

The messages are stable enough to copy into a runbook but might be reworded. The status code and `error.type` are part of the API contract, so match on those in code.